The head of a research group at a company on Claude Enterprise wants her analysts to have Claude Cowork gather information from websites with no extension involved. She asks the help desk who can switch that on and where.

The feature she wants is the Cowork built-in browser, which opens in the Claude side panel of the desktop app. On Team and Enterprise plans it is controlled for the whole organization in two steps:

1. Sign in to Claude as an Owner or Primary Owner.
2. In Organization settings, find Built-in browser and turn it on or off.

If she holds neither role, the request goes to someone who does. Because the feature rolls out gradually, the setting may not be visible until the rollout reaches the organization.